**Background session in Claude Code, saved conversation no longer on disk. Options?**

You have two, and both take the session ID shown in the error message. To delete the session's row:

```text
claude rm <id>
```

To run the session's original prompt again:

```text
claude respawn <id>
```

The respawn starts a fresh conversation, because the saved one was removed by transcript cleanup and can't be resumed.

`claude rm` doesn't always delete. Claude Code has certain kept cases, and when one of them applies, the command keeps both the row and the session's worktree and names the reason. Read its output to see whether the row was removed.